What happens if a deployment declares a Claude API key or token but leaves it blank? The Anthropic Java SDK v2 adopted the blank string as the credential when `fromEnv()` found it. On API version `2026-10-21`, the answer differs: Java v3's `fromEnv()` regards an empty key or token as unset, whether it sits in an environment variable or a system property. The C# SDK v13 applies the same treatment to two variables, `ANTHROPIC_API_KEY` and `ANTHROPIC_AUTH_TOKEN`.